**Troubleshooting: "I opened a Claude Platform resource and it isn't what I needed"**

Each entry below describes a mismatch between a developer's need and the Claude Platform resource they picked, along with the resource that fits.

**Symptom: you opened llms.txt hoping for an explanation of the Claude API.**
The file at https://platform.claude.com/llms.txt is a documentation index optimized for large language models (LLMs). If the goal is to give Claude a short guide to the API, use the "API primer for Claude ingestion" at https://platform.claude.com/docs/en/claude_api_primer, a concise API guide written for Claude to ingest. The primer and llms.txt together make up the platform's two resources for AI ingestion, a group separate from its learning resources.

**Symptom: you have been reading code samples, but you wanted an application to deploy.**
Deployable applications built with the Claude API are the Claude Quickstarts. Look for them on GitHub, in the repository https://github.com/anthropics/claude-quickstarts.

**Symptom: your prototype works, and you need deeper guidance for production.**
Turn to the use case guides, starting from https://platform.claude.com/docs/en/about-claude/use-case-guides/overview. They are in-depth production guides, and their subject is building common use cases with Claude.

**Symptom: you searched platform.claude.com for the Quickstarts repository.**
The host is different. The use case guides, the API primer and llms.txt all have addresses on platform.claude.com, whereas the Quickstarts are kept on github.com under the `anthropics` account, in a repository named `claude-quickstarts`.